Claude can help draft the rubric, the required markdown scoring criteria, for a Claude Managed Agents outcome (beta). The method has three steps: give Claude an artifact known to be good, ask for an analysis of what makes it good, and convert that analysis into criteria. This is a middle-ground approach, and it often produces better results than writing criteria with no example to start from. The resulting rubric is what the grader uses to evaluate the agent's artifact.